**`$.fs` and `$.process` calls in Claude Code mods**

`$.fs` and `$.process` are the calls a Claude Code mod (a plugin that runs code inside Claude Code) makes to work with files and programs. These calls can skip permission rules and `PreToolUse` hooks. With `Read(.env)` denied, for instance, a mod can still read that file through `$.fs.read`, or start a program that reads it. To limit a user's mod, keep it from loading or handle its calls in a policy mod.